A museum's collections team exports its cataloguing agent's saved notes every week and compares the list with the previous one. The developer is changing the beta header on those calls and worries that entries will come back shuffled or filtered differently, which would fill the comparison with false changes.

The notes are memories in a memory store, a beta Claude Managed Agents feature that keeps path-addressed text documents across sessions. The listing call is:

```
GET /v1/memory_stores/{memory_store_id}/memories
```

This endpoint behaves the same under `agent-memory-2026-07-22` and under `managed-agents-2026-04-01`. Results arrive in a stable, server-defined order, and the `path_prefix` and `depth` parameters apply the same way with either header. The weekly comparison is unaffected by the switch.

Only one of the two headers goes on the request, since sending both on a memory store call returns a `400` error. On Amazon Bedrock, the header is `managed-agents-2026-04-01`.